**`wait` calls to answer without delay (async tools)**

A `wait` call on the Claude Messages API shouldn't be held, meaning left unanswered for a while, in two cases. In the first, no tool call is running, so no result can arrive. In the second, the same response calls another tool as well. One message answers every call of a response, so a hold would postpone that tool's first result. A server tool call or an MCP connector call with no result counts as another tool call here.